A busy director opens a plan, finds she agrees with it, and wonders whether she must still click through every choice before replying. In pages made with the html-plan plugin, decisions live in `doc-ask` blocks, and the option carrying `checked` is the plan author's recommendation. The page labels it with a "suggested" tag. Because a recommendation is already selected, "I changed nothing" counts as a full answer from her.

This depends on the author marking a choice, and the html-plan skill says never to leave a radio group without a `checked` option. Here the author recommends three retries:

```html
<doc-ask id="retry">
  <p>Should a failed send retry on its own?</p>
  <label><input type="radio" name="retry" value="3" checked> Yes, 3 times, 5 minutes apart</label>
  <label><input type="radio" name="retry" value="no"> No <small>the user presses “Try again”</small></label>
</doc-ask>
```